An application might pass a screenshot together with a typed instruction and expect a written description back. That pattern, images and text on the way in and text on the way out, matches what Claude Fable 5.2 (`claude-fable-5-2`) supports. Images appear only on the input side for Claude Fable 5.2; its output type is text.